# FAQ: permission prompts for sandboxed commands in Claude Code

**After updating Claude Code, why do sandboxed Bash commands ask for permission?**
The default of `sandbox.autoAllowBashIfSandboxed` may be the cause. Before v2.1.324 it was `true`, and it is now `false`. When the value is `false`, a command in the sandbox goes through the regular permission flow, where the permission mode and your allow rules determine the outcome. In the `/sandbox` panel, the **Mode** tab names this regular permissions mode.

**What changes when the key is `true`?**
Claude Code enters auto-allow mode and runs most sandboxed Bash commands with no prompt. The key takes a Boolean and can sit in any settings file.

**Does `true` remove every prompt?**
No. Anything that can't run in the sandbox still follows the regular permission flow. The environment variable `CLAUDE_CODE_SUBPROCESS_ENV_SCRUB` also disables auto-allow.

**There is an ask rule for plain `Bash`. Will it still prompt?**
It may not. Under this setting, sandboxed commands can skip a bare `Bash` ask rule, meaning one with no command pattern. Plan mode and auto mode are the exceptions to that skip.

**How does the setting behave in auto mode?**
On Claude Code v2.1.345 and later, it doesn't approve commands in auto mode. It can still matter in one case. When `permissions.blockReadsOutsideWorkingDirectories` is turned on too, `sandbox.autoAllowBashIfSandboxed` can change whether a command that reads outside your working directories is reviewed by you or by the auto mode classifier.